A platform engineer plans to run a restocking agent repeatedly and worries about a run that gets through only part of its list. He needs the unfinished items to be visible so they are not lost between runs.

The reorder-policy skill of StockPilot, the example inventory agent in Anthropic's Code with Claude 2026 workshop, includes an instruction for this case. If Claude cannot action every at-risk SKU (product identifier) in one pass, it is told to report three things: how many it handled, how many remain, and the IDs of the remaining SKUs, which look like `SKU-0057`. The stated purpose of the list is that the next run picks those items up. The instruction sits with the skill's prioritization rules, which put stockouts first and sort each tier by ascending days of cover.